Suppose a write through the Claude Admin API (beta) dropped ranges from your organization's IP allowlist and systems are now blocked. Someone who manages the allowlist may be able to correct it on the settings page. Alternatively, go to an address that the list still includes and send a repaired list from there, using a credential with the ability to replace the list: an access token in a Claude Console organization, or an Enterprise Admin API key with `write:ip_allowlist` in Claude Enterprise. Anthropic support is the remedy if neither approach works.